What should come back when an agent asks to look at its saved notes? Mei-Lin, writing a recipe-development assistant on the Claude API, is unsure whether that request means a folder or a file.

In the Claude Cookbook's Python sample handler for the memory tool, `memory_20250818`, the `view` command covers both. If the tool input has no `path`, it defaults to `/memories`. For a directory it lists the entries in sorted order, adding a slash after subdirectories, or reports that it is empty. For a file it returns the contents with line numbers:

```python
if p.is_dir():
    entries = sorted(p.iterdir())
    if not entries:
        return "(empty directory)"
    return "\n".join((f"{e.name}/" if e.is_dir() else e.name) for e in entries)
content = p.read_text()
lines = content.split("\n")
return "\n".join(f"{i + 1:4d}\t{line}" for i, line in enumerate(lines))
```

Here `p` is the resolved path. A missing path other than `/memories` returns an error string.